**`allowedPluginMcpServers` and `deniedPluginMcpServers`**

`allowedPluginMcpServers` and `deniedPluginMcpServers` are Claude Desktop on 3P keys that apply to Code sessions as managed policy, which a separately deployed Claude Code policy can replace. The first produces `strictPluginOnlyCustomization` set to `["mcp"]`, an `allowedMcpServers` list holding your entries, and `allowManagedMcpServersOnly`, whether or not `managedMcpServers` is set. The second produces a `deniedMcpServers` list holding your entries, whether or not `allowedPluginMcpServers` is set.